**Q: Claude Tag just replied in our Slack channel and nobody tagged it. Is that a bug? Also, does each of us get a separate Claude?**

That's expected behavior. Claude Tag is designed as an ambient, multiplayer presence: there is one Claude per channel, shared by everyone in that channel, not one per person.

Wherever Claude Tag is on, mentioning it guarantees a reply, but a mention isn't required for one. At the top level of a channel it sometimes replies unprompted, when it judges it can answer the question or pick up the task. In a thread it's already part of, it keeps replying without a mention until someone quiets the thread.